The solar panel example in Claude Academy's course on Claude with Google Cloud's Vertex AI illustrates a clear prompt, meaning one that uses simple language and states exactly what is wanted. The vague version reads, "I need to know about those things people put on their roofs that use sun - those solar panel things, I think they're called." The better version for Claude is "Write three paragraphs about how solar panels work."